**I'm new to Claude for Manufacturing. After breakdown-diagnosis works out what's probably wrong with a machine, where does that go, and does everything then run on automatically?**

The breakdown-diagnosis skill is step 1 of Chain 4, which the plugin names "Breakdown to next report." Its output feeds the `daily-production-report` skill. The chain does not run straight through: it pauses at step 4 by nature, because step 4 is a human working on a physical machine. The diagnosis is also advisory throughout the chain. It stays that way until a technician confirms it, and its downtime record carries that state so the production report cannot present an unconfirmed cause as established.